Assertion flattening is failure mode 5 in the catalog of Anthropic's clinical-note-extract skill, which extracts structured findings from clinical notes. The catalog illustrates it with four errors. "Watch for nausea" is extracted as nausea-present, and "No chest pain" as chest-pain-present. "Mother had breast cancer" is extracted as patient-has-breast-cancer, and "Started on lisinopril for hypertension" as hypertension-caused-by-lisinopril. Rule 6, classify assertion, is the skill's guard against these mistakes.